**Worked Example: What One Approved Issue Relies On**

Suppose an operator has adapted Anthropic's archived `riv2025-long-horizon-coding-agent-demo`, the re:Invent 2025 coding agent, and an issue has just been approved. Following that issue shows which workflows, resources and modules are involved.

*Pickup.* `issue-poller.yml`, one of 5 GitHub Actions workflows, polls on a cron every 5 minutes. It finds the approved issue and triggers `agent-builder.yml`; it also detects stale sessions. The builder runs on `workflow_dispatch`, checks approval, acquires a lock and uses `invoke_agent.py` to invoke a session on AWS Bedrock AgentCore.

*Image.* The agent's Docker images sit in the ECR repository of the CDK stack `claude-code-reinvent`. AgentCore runs on Graviton, so the image must be ARM64:

```bash
docker build --platform linux/arm64 -t <ECR_URI>:latest .
```

The Dockerfile pins Python 3.12, above the 3.10+ that the `match` statement in `src/security.py` requires. It detects the architecture for the AWS CLI v2 download and installs an old Node.js from the Debian repos via apt. The `frontend-scaffold-template` uses features compatible with Node 18+.

*Running container.* The container's IAM role is `claude-code-agentcore-role`. Its workspace is on EFS and survives restarts, the GitHub token is in Secrets Manager, and the CloudWatch log group lies under `/aws/bedrock-agentcore/runtimes/`. The stack also has a GitHub Actions OIDC role, plus two S3 buckets and two CloudFront distributions for screenshots and the app preview.

*Code.* `bedrock_entrypoint.py` uses `GitManager` and `GitHubConfig` from `src/git_manager.py`, `GitHubIssueManager` from `src/github_integration.py` and `MetricsPublisher` from `src/cloudwatch_metrics.py`. The first two modules have no internal dependencies: beyond the standard library, they need only boto3 and PyGithub respectively.

*End.* Closing the issue triggers `stop-agent-on-close.yml`, which stops the running session.